Speaker notes in Claude Slides, Claude's feature for building slide decks in a conversation, hold text for the presenter and never appear on the slide itself. Claude can write them for you, and you can also type your own under each slide. If you ask Claude to write the notes as a script to read from, you can keep less text on the slides.